**Q: I'm new to MCP. I understand tools, but what are "prompts" on an MCP server?**

On a Model Context Protocol (MCP) server, a prompt is a ready-made set of instructions that the server offers to its clients. The server author writes it carefully once, and any client connected to the server can use it instead of composing instructions from nothing. A template is a good mental model: the wording is already worked out, and the aim is output that beats what a typical user would get from an improvised request. A server for documents, for instance, can ship a prompt that rewrites a document in markdown, so that nobody has to phrase that request themselves.